**Q: What do I actually get when I add the Studytote plugin to Claude? Is it just a bundle of prompts?**

It is more than that. The Studytote plugin for Claude has two parts. First, it connects the Studytote MCP server, which connects to studytote.com. Second, it adds five study-coaching skills, each described in the listing along with when it should be used. They are named assignment-coach, exam-prep, flashcard-review, study-coach and whats-due. In brief, assignment-coach helps with understanding and planning a task, exam-prep builds revision plans and practice questions, flashcard-review runs reviews of saved cards, study-coach describes how to tutor with Studytote, and whats-due shows upcoming deadlines.